Anthropic sorts the guardrails for non-promptable Claude Platform offerings (those whose products enforce limits on what end customers send or see) into three groups. The first group limits output, for example by returning the product's own data. The second limits instructions, for example by keeping end customers from changing the system prompt. The third keeps the limits working through screening, workaround checks, testing, monitoring and fixing gaps.